Step 7 of the design-space-explore skill in Anthropic's Claude for Manufacturing plugin is titled "Never touch the base model." The base model is the engineer's existing design in Autodesk Fusion from which variants are generated. Claude is told never to modify it in place: each variant is either a new document or a clearly named configuration of the base. Claude also states what was created and where. As a result, the original has nothing that needs approval or rollback.